A cap on calls per task is the stop for runaway loops in a Claude API agent. The application's code counts the calls and ends the task at the cap, without the model seeing the count. The matching signal is a last-call message, which tells the model on the turn before the cap that its next call is its last, so that it answers instead of being cut off. Calls are the unit to limit whenever looping is the risk.